**Q: Once my user clicks "allow" on a custom tool call, I run the tool immediately after sending the confirmation. That's correct for Managed Agents async tools, isn't it?**

No, wait for the server's echo. In a Claude Managed Agents session with async tools, store a custom call whose `evaluated_permission` is `"ask"` under its event ID. Start it only when a `user.tool_confirmation` event comes back with a matching `tool_use_id` and a `result` of `"allow"`, and only if the call has no result yet. In Python:

```python
# asked: dict of waiting calls; closed: IDs of calls with a result; run: your tool runner
if event.type == "agent.custom_tool_use" and event.evaluated_permission == "ask":
    asked[event.id] = event
elif event.type == "user.tool_confirmation":
    call = asked.pop(event.tool_use_id, None)
    if call and event.result == "allow" and call.id not in closed:
        threading.Thread(target=run, args=(call,)).start()
```